A junior research associate has been asked to write up a company's quarterly results and wants something to check her draft against before a senior analyst reads it. Anthropic's GitHub repository anthropics/financial-services contains a reference built for this kind of report. Within the earnings-reviewer agent plugin, the earnings-analysis skill includes a file at `plugins/agent-plugins/earnings-reviewer/skills/earnings-analysis/references/best-practices.md`.

The file covers quarterly earnings update reports in four ways: example headlines, both good and bad; ten tips for success; a list of common mistakes; and quality control checklists for content, format and length, and citations, among other areas. She can compare her headline with the examples and then work through the checklists item by item. The repository's README states that its agents draft analyst work product for review by a qualified professional and that nothing in the repository is investment advice.